**Can our SIEM tell us when someone changes our Security posture?**

*Our security team wants alerts rather than checking by hand. Is there anything to start from?*

Yes. The Compliance API Activity Feed records Security posture changes as activities. Once your SIEM (security information and event management system) stores those activities, you can run detection rules over them. Anthropic offers five sample rules, covering:

* a risk that was accepted
* a control attested as Failed
* an attestation changed by someone outside an allowlist
* a burst of changes by one person
* an attestation that ended automatically

All five read a single activity type, `org_security_control_attestation_updated`. Each sample is a plain description plus a query in no particular query language, so translate it into the syntax that your SIEM uses.